# Worked example: bringing a recipe service to Claude

A developer runs a recipe service with a public catalog and personal saved collections. She wants people to reach both from Claude, and she hopes to be listed in the directory.

**What to build.** She needs an MCP (Model Context Protocol) server, the component through which Claude gets access to a product or its data. Her users will encounter it in Claude as a connector.

**Where to run it.** A local server would run on each user's computer and could ship to the Claude desktop app as a desktop extension packaged with MCPB. She chooses a remote server instead. It lives on infrastructure she hosts, is reachable over the internet, works from every Claude app, and is the kind recommended for a directory listing.

**How to authenticate.** Her options are OAuth 2.0, a static credential that Claude sends in a request header on every call, or no authentication. Some supported types involve contacting Anthropic, so she checks that early. Saved collections belong to individual accounts, which points to OAuth 2.0. Catalog search needs no account, so she adds lazy authentication: people can search right away, and they sign in only when Claude reaches a tool that needs their account.

**How to package it.** Her Claude plugin's `.mcp.json` points at the hosted server, and she includes a skill that teaches Claude how to use it.

**How to get started.** She installs the official `mcp-server-dev` plugin from `anthropics/claude-plugins-official` in Claude Code. Using the Claude docs as its reference, it takes her interactively through building, testing, and packaging.